To cut repetition, the author of an esports tournament organizer writes one Ruby helper for both saving and replacing a team captain's Slack login. The helper always passes the ID of the login store first. That matches saving but not replacing.

The two calls in the Claude Managed Agents Ruby SDK have different shapes. A vault is the store, and a credential is one login inside it. Creating a credential starts from the vault, so `vault.id` is the first, positional argument. Updating starts from the credential, so `credential.id` takes that position and the vault becomes the keyword `vault_id:`.

```ruby
# auth and new_auth are mcp_oauth hashes built earlier
credential = client.beta.vaults.credentials.create(
  vault.id,
  display_name: "Alice's Slack",
  auth: auth
)

client.beta.vaults.credentials.update(
  credential.id,
  vault_id: vault.id,
  auth: new_auth
)
```

For later rotations the helper needs both IDs, so the app keeps `credential.id` as well as `vault.id`.